**Q: Which Claude Code hook events block with a plain `decision` at the root of the JSON?**

Nine events have the top-level `decision` pattern, with `decision: "block"` and a `reason`, as their decision pattern: `UserPromptSubmit`, `UserPromptExpansion`, `PostToolUse`, `PostToolUseFailure`, `PostToolBatch`, `Stop`, `SubagentStop`, `ConfigChange`, and `PreCompact`. Top-level means that the fields are not nested in `hookSpecificOutput`. The hook exits 0 and prints:

```json
{
  "decision": "block",
  "reason": "Test suite must pass before proceeding"
}
```

Some other events, such as `TaskCreated` and `PreModelSwitch`, accept `decision: "block"` as one of two options. `PreToolUse` differs: it decides with `permissionDecision` inside `hookSpecificOutput`.